**Q: I remember an error in the Ruby SDK saying streaming was "recommended". Now it reads "required". When did that change, and when did streaming helpers show up?**

The wording changed in version 1.4.0 of the Anthropic Ruby SDK, released on 2025-08-05, which updated the streaming error message to say 'required' instead of 'recommended'. It was the third of three streaming changes in consecutive releases. Version 1.2.0 (2025-07-18) added streaming helpers. Version 1.3.0 (2025-07-28) added a beta stream implementation and a fine-grained tool streaming example. If you saw 'recommended' in that error, you were running a version earlier than 1.4.0, and any code that matches on the old word should account for the newer text.